**Q: The default key on our GCS bucket drifted and attach now fails. What's the cleanest way to undo it?**

It's a Google Cloud Storage bucket used as customer-owned storage for Enterprise Frontier Safeguards (beta) on Claude Platform. Some objects were written while the wrong key was the default.

**A:** Go back to the folder you originally applied the setup file from and apply again with the same values. Read the plan and confirm that it destroys nothing. Once the original key is the default again, resend the Admin API attach request. Don't disable the key that was set in the meantime. Restoring the default doesn't re-encrypt anything, so objects written under that other key remain encrypted with it and it has to stay enabled.